A task that has to install packages or fetch data depends on reaching the network. When Claude Code runs that task remotely in a cloud session, the environment is a virtual machine whose security controls include restricted network access. The user can adjust for the task's needs by configuring the environment's level of internet access.